**I keep hearing "advisor" and "orchestrator" for multi-model Claude setups. When does each make sense?**

They solve different problems. An advisor is a second model that your working model consults. Try it when a lower-cost Claude model handles the job well but stalls only at hard decisions. It helps solely when the working model does consult it, so do two things first: price the advisor's model running alone at low effort, and measure how often the consultation happens.

An orchestrator fits work too large for a single context window. You split the job into parts and pass those parts to lower-cost models.

Both multimodel levers are narrower than prompt caching, which was usually the biggest saver in Anthropic's measurements.